How can a prompt point at one picture out of several sent through the Claude API? Give each one a name by putting a brief `text` block before it. Once named, a picture can be mentioned in the question and again in later turns. The recommended names are numbered labels: `Image 1:`, `Image 2:`, and onward. The Python SDK example below builds the `user` content for Claude Opus 5.6 from two base64 PNG strings, `image1_data` and `image2_data`, and asks the question last.

```python
content = [
    {"type": "text", "text": "Image 1:"},
    {"type": "image", "source": {"type": "base64", "media_type": "image/png", "data": image1_data}},
    {"type": "text", "text": "Image 2:"},
    {"type": "image", "source": {"type": "base64", "media_type": "image/png", "data": image2_data}},
    {"type": "text", "text": "Which has more contrast, Image 1 or Image 2?"},
]

client = anthropic.Anthropic()
message = client.messages.create(
    model="claude-opus-5-6",
    max_tokens=1024,
    messages=[{"role": "user", "content": content}],
)
```